Holding an `fdrl_...` ID, an organization UUID and perhaps a `wrkspc_...` ID, an operator deploying Claude Platform MCP tunnels (research preview) with Helm needs to know where each one goes. The rule ID belongs in `federationRuleId` and the UUID in `organizationId`. The workspace ID is only for a tunnel outside the default workspace, with the federation rule's service account a member there, and it goes in `workspaceId`. All three are keys of the `api.wif` block in `values.yaml`.

```yaml
api:
  wif:
    federationRuleId: "fdrl_..."
    organizationId: "00000000-0000-0000-0000-000000000000"
    workspaceId: "wrkspc_..."
```